# Design note: a Stop button for dreams on Google Cloud (Anthropic managed)

**Context.** Our internal tool starts dreams through the Dreams API, which is in research preview. Each dream runs asynchronously: it reads a memory store together with past sessions, and then writes that store out again in reorganized form. Operators want to stop a dream while it is `pending` or `running`.

**Request.** The button triggers this call, with an empty body and an access token printed by gcloud:

```bash
curl https://claude.googleapis.com/v1/projects/$ANTHROPIC_GOOGLE_CLOUD_PROJECT/locations/global/workspaces/$ANTHROPIC_GOOGLE_CLOUD_WORKSPACE_ID/invoke/v1/dreams/$DREAM_ID/cancel \
    -X POST \
    -H 'Content-Length: 0' \
    -H 'anthropic-version: 2026-10-21' \
    -H 'anthropic-beta: dreaming-2026-04-21' \
    -H "Authorization: Bearer $(gcloud auth application-default print-access-token)"
```

**Display.** On a 200 response the body is a `BetaDream` object whose `type` is `"dream"`, and the detail panel is filled from its fields:

- The header row shows `id`, `status` and `session_id`.
- The timeline shows `created_at`, `ended_at` and `archived_at`.
- The configuration area shows `instructions`, the `id` and `speed` inside `model`, and `output_behavior`, which looks like `{"type": "create_new"}`.
- The memory area lists `inputs` and `outputs`, whose entries look like `{"memory_store_id": "...", "type": "memory_store"}`.
- The error area shows the `message` and `type` inside `error`.
- The token area shows the four `usage` counters, `input_tokens`, `output_tokens`, `cache_creation_input_tokens` and `cache_read_input_tokens`, labeled as provisional.

**Isolation.** All parsing of the object lives in one module, because research preview shapes may change without a deprecation period.